**Where usage goes when Cowork's features are inside claude.ai chat**

Chat and Cowork usage does not always appear under `chat` or `cowork` in the beta organization Analytics API on the Claude platform. A member who has turned on Chat and Cowork unified, meaning Cowork's features inside claude.ai chat, has both kinds of usage reported under a separate value. Filtering by that value is accepted only where the feature is available. In the `BetaAnalyticsUsageCostProductFilter` type, the value is `chat_cowork_unified`.